A label search by ID came back with nothing, and the skill concluded there were no leads in the inbox, yet 201 real inquiries sat under that label. A broken query and a truly empty mailbox produce the same output, so a zero should be checked against another signal, such as the message count the label reports, before it is passed on. Saying "no results" asserts something about the business. This cross-checking rule appears in `small-business/shared/absent-is-not-zero.md`, part of Anthropic's Small Business plugin.